**Q: Will the VectorDB from the Claude Cookbook insurance ticket classifier re-embed my training tickets every time I rerun the notebook?**

No. In the Claude Cookbook guide "Classification with Claude" (published May 19, 2024), the Python method `VectorDB.load_data(data)` makes two checks before it calls VoyageAI's embedding model. If embeddings and metadata are already in memory, it returns immediately. If the pickle file at `self.db_path` (`./data/vector_db.pkl`) exists, it loads from disk instead. Only when both checks fail does it embed the training texts and save the database.

```python
if self.embeddings and self.metadata:
    print("Vector database is already loaded. Skipping data loading.")
    return
if os.path.exists(self.db_path):
    print("Loading vector database from disk.")
    self.load_db()
    return
```

Because the existing file wins, the `data` argument is not embedded while that file is present.